A Claude user who wants to find out which skills exist, meaning packaged instructions and resources that teach Claude specialized tasks, can look through a directory of them. The route starts on the skills page and takes two clicks. The first is on "+", and the second, which opens the directory, is on the option labeled "Browse skills".